A school bus routing tool still calls Claude Opus 4.5 (`claude-opus-4-5-20251101`). Its developer wants leaner answers overall but deep reasoning on tangled routes, and wonders whether one setting has to give way to the other.

Both can be used together. Claude Opus 4.5 is the only extended-thinking-only model that supports effort, and there effort works alongside `budget_tokens`, the thinking token budget. Tune them in order. First choose the effort level for the task in `output_config.effort`, which governs work across the whole response. Then size `budget_tokens` to the reasoning depth that the routing problem needs.

The model's status matters for planning. Claude Opus 4.5 is deprecated on Anthropic-operated platforms, and Anthropic's Model deprecations page gives the retirement date and recommended replacement. Partner-operated platforms set retirement schedules of their own.